The session has gone idle, a workflow run is still open, and nothing has been evaluated yet. That is expected in Claude Managed Agents (beta). A workflow run is one execution of an agent-written program that runs many agents, and no evaluation begins until it is no longer open, whether it is actively running or idle. After it ends, the agent takes a turn to read what the run returned, and that turn can start the evaluation of your defined outcome.